**When a template won't start from Claude Code**

A member of a Team or Enterprise organization who can't use a claude.ai artifact template, such as Claude Docs, from Claude Code should check whether the organization has it switched on. If it's off, ask an Owner to enable it on claude.ai, in **Organization settings > Artifacts**. Enterprise plans that use custom roles add a second check: the member's role has to include that template. On any plan, the Claude Code session itself must be one where artifacts, the pages Claude Code publishes to claude.ai, are available.